A developer of a knitting-pattern converter generates her project's README badges from a small YAML file. Her agent's commands run on a spare machine in the office, so she gave that part its own `hipaa` field and left it blank, guessing that it might be rated separately from the hosted service.

It is not rated separately. That machine runs a prebuilt self-hosted worker, the ready-made `ant` CLI or SDK program that claims sessions for Claude Managed Agents (beta) and runs their tool calls on her host. Managed Agents carries the HIPAA status "Not eligible", and the status applies to all Managed Agents sub-features. Self-hosted workers are one of those sub-features. She can drop the extra field and record one value, "Not eligible", for Managed Agents and its workers together.